**Decision guide: who needs to act after `@Claude connect` in Claude Tag**

In Claude Tag setup, `@Claude connect` is the Slack message that asks Claude for a pairing code, the code that links the workspace to a Claude organization. Claude's reply tells you whose help is needed next.

| The reply says | What it means | Who acts, and how |
| :- | :- | :- |
| "Only Slack workspace admins (or Enterprise Grid org admins) can link this workspace to a Claude organization" | Slack reports that the sender isn't a workspace admin, so no code was issued. | A Slack workspace admin sends `@Claude connect`. On Enterprise Grid, a Grid organization admin can also send it. |
| "This workspace's Claude app installation is out of date — it hasn't granted the [permission name] permission(s)" | The Claude Slack app never received a permission it now needs, and Claude can't issue a code yet. | A Slack admin reinstalls the app or approves its updated permissions, then asks again. |
| The out-of-date message names "this Slack organization's Claude app installation" | This is the Enterprise Grid version of the same problem. | A Slack organization admin reinstalls the org-wide app from inside one of the Grid's workspaces with **Install to entire organization**. |
| A pairing code, plus a footnote that the install "is out of date" | A code was issued despite the older install. | A Slack workspace admin removes the footnote by reinstalling over the existing app and approving Slack's consent screen. |

Every role in the last column is a Slack role. For the first row in particular, being an Owner of the Claude organization doesn't pass the check, because Claude goes by the role Slack reports for the sender.